`entries-dir` is an input of the `validate-plugins` action in anthropics/claude-plugins-community, empty by default. It is set by repos that store one marketplace entry per file, such as `.claude-plugin/plugins/<name>.json`. Setting it enables two invariants: I6, which requires the filename to match the entry's name, and I7, which forbids a PR from editing the assembled `marketplace.json` directly.

```yaml
        with:
          marketplace-path: .claude-plugin/marketplace.json
          entries-dir: .claude-plugin/plugins
```